The `effort` parameter steers the depth of adaptive thinking, the mode where Claude Sonnet 5 decides how much to think. On Claude Sonnet 5, `effort` defaults to `high` both on the Claude API and in Claude Code. Anthropic advises choosing a level for each workload. The default is model-specific: Claude Sonnet 5.6, for example, defaults to `medium` on the Claude API.